**`TitledMultiSelectEnumSchema`**

`TitledMultiSelectEnumSchema` is the definition for multiple-choice enums with a display name per value in the JSON meta-schema proposed by SEP-1330, a Model Context Protocol (MCP) proposal created 2025-08-11. It requires `type`, fixed to `"array"`, and an `anyOf` array placed at the top level of the schema:

```json
"required": ["type", "anyOf"]
```

A string `title` and a string `description` are optional, and `additionalProperties` is `false`. The SEP's example multi-select schema nests `anyOf` under `items` instead. Since SEP-1330 is a historical record, the current MCP specification decides the shape to implement.